A solo chat with Claude involves one person. In a Slack channel where Claude has been added as a member, the situation changes: a question tagged to Claude and Claude's reply are open to all members of the channel, who may read along and take part. This shared, joinable exchange is how Claude Tag behaves in Slack channels.